**Code review: header handling for MCP Streamable HTTP (2026-07-28)**

The pull request adds header logic to a Model Context Protocol (MCP) client, proxy and server. Its rules, in pseudocode:

```text
client: set Mcp-Name to params.name, unchanged
proxy:  remove any Mcp-Param-* header not on the known list
server: look up the header named exactly "Mcp-Method"
server: compare lowercase(Mcp-Method value) with lowercase(body method)
server: strip invalid characters from Mcp-Param-Region, then continue
```

**Line 1.** The name cannot always be copied unchanged. Tool and prompt names are only SHOULD-constrained to header-safe characters, so the Base64 rule used for parameter headers covers `Mcp-Name` too. A name or resource URI outside the safe set goes out as `Mcp-Name: =?base64?{Base64EncodedValue}?=`. A prompt called `Hello, 世界` would be sent as `Mcp-Name: =?base64?SGVsbG8sIOS4lueVjA==?=`.

**Line 2.** `Mcp-Param-{Name}` headers mirror tool parameters that a server annotated with `x-mcp-header`. An intermediate server that does not recognize one MUST forward it and otherwise ignore it, following the HTTP Semantics RFC. Please delete this filter.

**Line 3.** RFC 9110 defines header names as case-insensitive, and both clients and servers MUST compare them case-insensitively. As written, the lookup misses `mcp-method`.

**Line 4.** This makes the opposite mistake. Header values, method names among them, are case-sensitive, so lowercasing both sides would accept `TOOLS/CALL` as a match for `tools/call`. Compare them as received.

**Line 5.** Cleaning the value and carrying on is not permitted. When a header the server recognizes as `Mcp-Param-{Name}` holds invalid characters, the server MUST reject the request.

Requesting changes on all five lines.